An events coordinator opens her company's iPhone app to run a rehearsal. The Zoom meeting screen appears as it should, but she never gets in. She forwards a screenshot to the developer and asks what could be wrong when everything looks fine.

The developer can match the symptom in the Meeting SDK iOS preflight runbook that ships with the Zoom plugin for Claude. Its fast decision tree says that a UI that loads but cannot join points to a wrong role, ZAK or password field, or to invalid meeting data.

That gives a short list to inspect. The role should fit the person, since the runbook calls for role-appropriate credentials at join or start. The ZAK, which the runbook lists for host start flows when needed, should be correct. The password field and meeting data such as `meetingNumber` should be valid.